**Q: I've been treating each uploaded file in the Claude Compliance API as belonging to exactly one chat and one message. That's a safe assumption, isn't it?**

It isn't. One file can be referenced by multiple messages, and those messages can be spread across multiple chats. For that reason the chat file metadata in the Claude Compliance API, returned by `GET /v1/compliance/apps/chats/files/{claude_file_id}`, uses two arrays of strings rather than single values. `claude_chat_ids` lists the chats that the file is attached to, and `message_ids` lists the IDs of the chat messages that it is attached to. Code that reads only the first entry of either array can miss the other attachments.